**Is there a ready-made Claude workflow for starting and ending my workday?**

Claude Academy has a use case called "Daily bookends" that does this in Claude Cowork. It produces two short pieces of writing each workday: a one-page briefing that opens the morning and a wrap that closes the evening. The briefing tells you what's urgent, what's due and who is waiting on you, and the wrap records what got done, what slipped and what tomorrow should open with. Claude Academy lists the use case at about 10 minutes. Look for it as a Claude Cowork workflow, since that is the product it's written for.